**Q: Sometimes I attach to a background session in Claude Code and just get `Session is starting` instead of a reply. Is it broken, and can I avoid the lag for the session I use most?**

That note calls for waiting. The supervisor, the process that manages Claude Code's background sessions, is restarting the session's process, so give it time to finish after you attach.

To keep a particular session responsive, pin it. Open agent view with `claude agents` and pin the session with `Ctrl+T`. Agent view is in research preview, so its interface and keyboard shortcuts may change as the feature evolves.